No success page from Anthropic appears when a customer completes approval for Linked billing (beta, Claude API), so a help article shouldn't tell customers to wait for one. The browser is sent straight back to the developer's app. The action that leads there comes on the final screen, where the person reviews what the app can do and the spend cap that limits its monthly billing. The button they click is **Link and authorize**.